**Publishing a Linked billing app with no homepage**

Can a Linked billing app be published when it has no homepage and its developer has proven no domain? It can, if Anthropic invoices the developer's organization for API usage and that organization doesn't purchase prepaid credits. Neither item is required for publishing in that case. The Claude Platform OAuth beta names this payment arrangement invoiced billing, and the exemption depends on it.